**Briefing: scope, metadata and support files of `zoom-video-sdk-react-native`**

*What it is.* `zoom-video-sdk-react-native` is a skill inside the partner-built Zoom plugin in GitHub's anthropics/knowledge-work-plugins repository. It serves teams whose React Native app needs a fully custom mobile video session built with Zoom Video SDK.

*How it declares itself.* The metadata block at the top of its SKILL.md reads:

```yaml
name: zoom-video-sdk-react-native
description: |
  Zoom Video SDK for React Native. Use when building custom mobile video session experiences
  with @zoom/react-native-videosdk, event listeners, helper-based APIs, and backend JWT token flows.
user-invocable: false
triggers:
  - react native video sdk
  - zoom react native video sdk
  - "@zoom/react-native-videosdk"
  - custom video react native
  - react native session join
  - zoom videosdk react native
```

Two points stand out in that block. The `user-invocable` field is set to `false`. The `triggers` field lists six phrases, one of which is the package name itself, while the others combine "react native" with words about the Video SDK, custom video or joining a session. The description ties the skill to event listeners, helper-based APIs and JWT (JSON Web Token) flows handled by a backend.

*What it offers when something goes wrong.* Under its Operations heading the skill links RUNBOOK.md, which it describes as a 5-minute preflight and debugging checklist. Three troubleshooting pages sit alongside it:

- Common Issues, at `troubleshooting/common-issues.md`
- Version Drift, at `troubleshooting/version-drift.md`
- Deprecated and Contradictions, at `troubleshooting/deprecated-and-contradictions.md`

*Neighbors.* The related skills that it names are zoom-video-sdk, zoom-oauth and zoom-general.